An online travel agency bought committed throughput for its itinerary chatbot. After moving requests to US-only processing, the operations engineer sees the commitment being used up faster even though traffic hasn't grown.

This is how Priority Tier on Claude Platform counts US-only inference. Setting `inference_geo: "us"` keeps inference on US-based infrastructure and, on Claude 4.6 and later models, is priced at 1.1x. With a Priority Tier commitment, the multiplier also changes how tokens count against capacity: every token consumed with `inference_geo: "us"` draws down 1.1 tokens from the committed TPM (tokens per minute). So 100,000 US-only tokens use 110,000 tokens of the commitment. The behavior is consistent with how other pricing multipliers, such as prompt caching, affect burndown rates. To plan capacity, she should multiply expected US-only token volume by 1.1.